**Meta Ads by OG: what's included? WhatsApp ads too?**

Click-to-WhatsApp ads are covered. The Claude marketplace listing for the plugin Meta Ads by OG: Facebook & Instagram Ads shows a component named `meta-ads` under "What's included," described as "Meta Ads (Facebook and Instagram) with Opus Growth." Its description lists campaigns, ad sets and ads, followed by Instagram post ads and click-to-WhatsApp, Messenger and Instagram Direct ads. It also names lead forms, audiences, pixels and conversions. The description trails off with an ellipsis after "conversions," so the items visible on the listing may not be the complete set that `meta-ads` handles.